Code Review is the managed service for having Claude review pull requests, and it is the fastest way to start. An Owner of your Claude organization enables the service and selects the repositories that it covers. The alternative is running the review in your own CI with the claude-code-action, which suits teams that need control of the pipeline or want API calls routed through their own cloud agreement.